The team behind a gardening-advice app named one eval criterion `mentions_hardiness_zone_when_relevant`. That name is clear in their grading code, but in the report it trails off into dots.

In a hillclimb eval report, built from a `hillclimb/v2` `state.json`, a `Metric` without a `label` displays its `id` instead. The legend has limited width and truncates long text with an ellipsis. The fix leaves the `id` alone, since it is the key used in `scores{}`, and adds a short display name. A `label` should stay at 14 characters or fewer.

```json
{
  "id": "mentions_hardiness_zone_when_relevant",
  "label": "Zone cited",
  "kind": "binary"
}
```

"Zone cited" is ten characters, inside the recommended limit.